A ferry operator's kiosk once answered passenger questions about timetables, using a fallback chain: try one model, and if the call fails, try the next. The chain lists `claude-instant-1.2`, `claude-instant-1.1` and `claude-instant-1.0`. Now all three attempts fail, and the screen shows only an apology.

The chain can't recover, because Anthropic retired those three Claude Instant models together on November 6, 2024. Requests to a retired model fail; on the Claude API, the Messages API returns a 404 `not_found_error`.

Anthropic recommends one replacement for `claude-instant-1.0`, `claude-instant-1.1` and `claude-instant-1.2` alike: `claude-haiku-4-5-20251001`, which is Claude Haiku 4.5. The kiosk developer removes the three retired IDs, sends requests to that model, and checks its answers against real passenger questions. The retirement date holds for Anthropic-operated platforms, while partner-operated platforms schedule retirements themselves.